**Q: Cross-border transfer analysis in `/privacy-legal:dpa-review`: what gets identified for each route?**

Five things, for every origin/destination pair. The `dpa-review` skill, part of the privacy-legal plugin in Anthropic's claude-for-legal repository, reviews Data Processing Agreements (DPAs). When a DPA contemplates cross-border data transfers, the skill has Claude identify, for each pair:

1. The applicable regime.
2. Whether any adequacy decision is in force.
3. Which transfer mechanism is required or available.
4. Whether a transfer impact assessment or equivalent is required.
5. What supplementary measures may be needed.

The analysis is done pair by pair, so a DPA that sends data along several corridors gets these five answers for each corridor.